Getting the Claude Cookbooks repository ready to work in requires installed dependencies, active pre-commit hooks and an API key. Dependencies come from `uv sync --all-extras`, and `uv run pre-commit install` puts the hooks in place. For the key, `cp .env.example .env` creates the `.env` file, into which an `ANTHROPIC_API_KEY` is then added by hand. These steps make up the Quick Start in the CLAUDE.md of anthropics/claude-cookbooks.